A readable key and an impersonated proxy are the two dangers of sharing a certificate authority (CA) with a Claude Enterprise MCP tunnel. The first arises with "Your own CA": a company CA deployed there would have its key open to whoever can read the Kubernetes namespace's Secrets or, on Docker Compose, `data/`. The second arises with "Your own server certificate": a connect token holder who obtains a certificate for the tunnel domain from that CA can pose as your proxy. A CA dedicated to the tunnel is the rule for both options.